**ArchiveVault and ArchiveCredential: archiving at two levels**

ArchiveVault archives a vault, and ArchiveCredential archives one credential within a vault. Both belong to the Claude Managed Agents API (beta), where a vault stores secrets that Anthropic manages and a credential is one of those secrets. Each is a `POST` request to a path ending in `/archive`. They are distinct from DeleteVault and DeleteCredential, which use the `DELETE` method.

```
POST /v1/vaults/{vault_id}/archive                               # ArchiveVault
POST /v1/vaults/{vault_id}/credentials/{credential_id}/archive   # ArchiveCredential
```